Priya's real-estate tool shows agents a listing blurb while Claude writes it. Downstream code, written earlier for non-streamed calls, expects a whole message object, so she has started rebuilding one by hand from the pieces: gluing text together, copying the token count, assembling the fields herself.

That reconstruction is unnecessary in the Claude API's TypeScript SDK. The stream returned by `client.messages.stream()` has a `finalMessage()` method, and it gives the complete `Anthropic.Message` object even though the response was streamed. She can process events for the live display and then ask for the finished message:

```typescript
const stream = client.messages.stream({
  model: "claude-opus-5-6",
  max_tokens: 64000,
  messages: [{ role: "user", content: "Write a blurb for a two-bedroom loft" }],
});

for await (const event of stream) {
  // Update the live preview...
}

const finalMessage = await stream.finalMessage();
console.log(`Tokens used: ${finalMessage.usage.output_tokens}`);
```

Her downstream code receives `finalMessage` as an `Anthropic.Message`, with fields such as `usage` already filled in.